**Q: For months I've tuned effort on one mid-tier Claude model and the bill has plateaued. What am I not seeing?**

Probably the row above you. In eval-driven cost searches on the Claude API, the cheapest configuration is frequently a stronger model at lower effort. The stronger model tends to spend fewer tokens on the same task, so it can win on price and on score together. Your procedure fixed the model at default effort first and tuned effort afterward, and that order never tests such a cell. Search model tier and effort jointly. Don't plug in a fixed savings percentage, though: the lower token use is a measured direction, not a set magnitude, so measure it on your own eval.